A marketing coordinator starts using a copywriting tool built on the Claude API. The tool offers to charge its usage to her company's Anthropic account, and she wonders whether she can agree on her own or must ask someone else.

The answer depends on her role. The offer is linked billing, a beta feature announced on November 17, 2026, that bills a customer's usage of a product to the customer's Claude Platform organization. The link must be approved by someone who holds the Admin or Billing role in the customer's organization, and the approval happens on an Anthropic-hosted page.

If the coordinator holds one of those two roles in her company's Claude Platform organization, she can approve it there. If she holds neither, she asks a colleague with the Admin or Billing role to do it.